**Getting more agents to read a branch's changes**

When `/claude-security scan my branch at high` isn't thorough enough for a change, the Claude Security plugin in Claude Code can put more agents on it. The tradeoff is a longer run at several times the cost. The resulting report includes vulnerabilities that predate the change too. To ask for this, drop the scan effort wording (`at high`) and use `--change-scan-effort high` in its place, so the request reads `/claude-security scan my branch --change-scan-effort high`.